After her company's move to unified Claude, the Claude Enterprise experience that combines chat and Cowork, a data analyst named Mei files one ticket with two complaints. The model she used before is no longer available to pick, and she can't add a folder from her laptop or an MCP (Model Context Protocol) server.

The technician has to look in two different systems. For the missing model, he checks Efficient mode and the organization's model allowlist, found on the Models page in Organization settings or on the Models tab of Mei's role.

The folder and the MCP server are an exception among helpdesk checks, because the control isn't in Organization settings. He opens the organization's device management tool and checks the device policy for the Claude desktop app.